A gardening app lets Claude look up frost dates by city. Its developer saw the lookup's arguments arrive as broken pieces of text, so he declared the arguments as a string in his type definitions. The finished response then fails his type check.

Two different shapes are involved. When the Claude Messages API streams a `tool_use` content block (Claude's request to call a tool), it updates the block's `input` field with `input_json_delta` deltas:

```sse
event: content_block_delta
data: {"type": "content_block_delta","index": 1,"delta": {"type": "input_json_delta","partial_json": "{\"location\": \"San Fra"}}}
```

The `partial_json` value is a partial JSON string, a format chosen to support maximum granularity. The final `tool_use.input`, by contrast, is always an object. His types need both: a string for each `partial_json` fragment and an object for the completed `input`.